`user_location` on `web_search` and `max_content_tokens` on `web_fetch` follow an order of precedence in multiagent Claude Managed Agents sessions. The first sets an approximate search location and the second caps fetched text. Unlike domain lists, whose allow-lists intersect and block-lists union, these values are never merged across agents. The agent's own value comes first, the calling agent's is next, and the coordinator's is last. A roster entry of `{"type": "self"}` follows the coordinator.